Each morning a surf school posts one sentence about conditions on its website. The TypeScript job behind it has no use for intermediate steps and needs only Claude's closing answer.

In the Anthropic TypeScript SDK, awaiting the tool runner (beta), which runs tools when Claude calls them, produces the final message:

```typescript
import Anthropic from "@anthropic-ai/sdk";
import { betaZodTool } from "@anthropic-ai/sdk/helpers/beta/zod";
import { z } from "zod";

const client = new Anthropic();

const getWeatherTool = betaZodTool({
  name: "get_weather",
  description: "Get the current weather in a given location",
  inputSchema: z.object({ location: z.string() }),
  run: async (input) => JSON.stringify({ condition: "Sunny" })
});

const finalMessage = await client.beta.messages.toolRunner({
  model: "claude-opus-5-6",
  max_tokens: 1024,
  tools: [getWeatherTool],
  messages: [{ role: "user", content: "Summarize today's weather in Biarritz." }]
});

for (const block of finalMessage.content) {
  if (block.type === "text") {
    console.log(block.text);
  }
}
```

The answer lives in `finalMessage.content`, a list of blocks. The job reads `block.text` only from blocks whose `type` is `"text"`. The `betaZodTool` helper requires Zod 3.25.0 or higher.